**We automate most of our infrastructure. I assumed the Admin API support in Anthropic's ant CLI and SDKs was limited to the basics, meaning members and invites. Correct?**

No, it reaches further than that. In the beta announced on Aug 26, 2026, Anthropic listed nine areas that the Admin API covers in the ant CLI and in the Python, TypeScript, C#, Go, Java, PHP, and Ruby SDKs. Members and invites are two of them. The other seven are organization info, workspaces, API keys, rate limits, service accounts, workload identity federation, and customer-managed encryption keys. In the SDKs, the Admin API sits under `client.beta.organization`, so that is the place to start when scripting any of these areas.